**I've been switching off Managed Agents tools one by one whenever I notice the agent doesn't use them. Is that the normal way?**

The recommended approach runs in the opposite direction. In Claude Managed Agents (beta), set `default_config.enabled` to `false` on the agent toolset, and then enable only the tools that the agent needs. You end up with the smallest tool set by adding to an empty baseline, so nothing depends on you spotting each unused tool.

The field name varies with the SDK language: Java and PHP use `defaultConfig.enabled`, while C# and Go use `DefaultConfig.Enabled`. A good way to start is to write down the steps of the agent's job and enable a tool only when a step calls for it.